**`components` on the Plugin object**

`components` is an array field on the Plugin object that the Plugins API's Create Plugin endpoint (`POST /v1/organizations/plugins`) returns. In the example response it has one entry with a `description`, a `name` and a `type`:

```json
"components": [
  {
    "description": "description",
    "name": "review-pr",
    "type": "skill"
  }
]
```

The entry shown has the name `review-pr` and the type `skill`. The Plugins API is available to Claude Enterprise organizations only, not to Claude Platform (Claude Console) organizations or organizations with HIPAA readiness enabled.